`Claude Code's fullscreen renderer didn't finish starting last time on this machine` is the startup line Claude Code prints after one failed start of fullscreen rendering, its research preview display mode. A failed start is a crash before the session started successfully. The session that shows the line runs in the classic renderer, and the fallback is temporary: the next session the user starts tries fullscreen again. The fallback dates from v2.1.236. The line isn't printed when the crash followed an accepted fullscreen startup dialog.